# Troubleshooting: Delete File Returns HTTP 400

**Symptom.** A `DELETE /v1/files/{file_id}` request to the Claude API Files API (the Delete File endpoint in the beta reference) comes back with status 400 instead of a confirmation.

**What success would have looked like.** A completed deletion returns a `BetaDeletedFile` object. Its string field `id` gives the ID of the deleted file. Its optional field `type` defaults to `"file_deleted"` and never takes another value for file deletion.

**Why the status is not enough.** Delete File lists four specific error codes, and every one of them uses HTTP status 400. The status line alone cannot tell you which of them occurred.

**Where to look.** Open the response body and follow the path `error`, then `details`, then `error_code`. The value of `error.details.error_code` is the specific code. Compare it with this list:

| `error.details.error_code` | HTTP status |
|---|---|
| `claude_code_key_creator_not_member` | 400 |
| `cmek_key_disabled` | 400 |
| `cmek_key_network_blocked` | 400 |
| `organization_on_hold` | 400 |

Match the full string, since two of the codes share the prefix `cmek_key_` and differ only in the ending.

**If the failure matches none of the four.** The table does not cover every possible failure. Any method of the Claude API can also return the general HTTP errors, and Delete File is no exception. Error handling for this call needs a fallback branch in addition to the branches for the four named codes.